League's share of AI-authored code climbed from roughly 70% to 98% in the four months after the Accelatron, the healthcare company's 48-hour backlog-to-production event in March. Anthropic's Claude Enterprise case study reports the figure as tracked on League's engineering metrics platform. It also states that League's engineers merged roughly two to three times as many pull requests per week as before the Claude rollout.